Destroying `anthropic_beta_claude_tag_slack_channel` does more than end Terraform's management of a Slack channel. The channel is removed from Claude Tag itself, and its sessions and memory go with it. There is no undo. If you only want Terraform to let go while the channel stays in Claude Tag, use a `removed` block or `terraform state rm` in place of a destroy. The resource belongs to the Claude Tag API, which is in beta for Claude Enterprise organizations only.